For years of ordinary tool calls, a courier company's Go loop has sent each result along with a short text note such as "driver is running late". The developer is now letting executed code call the parcel tracking tool, and wonders whether the old reply step can stay.

It needs two changes. The feature is programmatic tool calling on the Claude API, enabled in the Anthropic Go SDK by `AllowedCallers: []string{"code_execution_20260120"}` on the tool, with `CodeExecutionTool20260120Param` declared beside it. No beta is involved. A pending call arrives as a `ToolUseBlock`, and the request that answers it has two requirements.

First, it must carry the container id, or the API rejects it:

```go
Container: anthropic.MessageCreateParamsContainerUnion{OfString: anthropic.String(response.Container.ID)},
```

Second, its user message must hold only `tool_result` blocks. The text note cannot be part of that message.